Where does `await` go when TypeScript code uses a message thread (beta), the Claude Messages API feature that keeps a conversation server-side between requests? It goes on each turn and not on setup. With `@anthropic-ai/sdk` 1.2.0 or later, the settings are passed once to `client.beta.messages.thread`, and every user message then goes through `await thread.send`.

```typescript
import Anthropic from "@anthropic-ai/sdk";

const client = new Anthropic();

// No await here
const thread = client.beta.messages.thread({
  model: "claude-opus-5-6",
  max_tokens: 16000,
  cache_control: { type: "ephemeral" },
  system: "You are a cooking tutor.",
  unsupportedRequestBehavior: "continue_unthreaded",
});

// One await per turn
await thread.send({ role: "user", content: "I want to bake bread." });
const reply = await thread.send({ role: "user", content: "Which flour?" });
```